**The Auto-scroll setting in Claude Code**

Auto-scroll is an option in the `/config` panel that affects auto-follow, the behavior in Claude Code's fullscreen rendering (a research preview) that keeps the view on the newest output. Setting Auto-scroll to off keeps auto-follow paused even after you send a message or scroll to the bottom of the conversation. To change it, run the command below and switch Auto-scroll off.

```text
/config
```